A fresh context window that still carries everything gathered during planning is the goal of one handoff step in working with Claude Fable 5. The method is to open a new session after the plan is satisfactory and supply the artifacts, such as a prototype and a spec file, in the prompt for an agent to implement. Anthropic's Thariq Shihipar reports this as his own practice in "A field guide to Claude Fable 5: Finding your unknowns" (July 6, 2026).